The `contact-center/ios` skill in the Zoom plugin for Claude, which covers the Zoom Contact Center SDK for iOS, is marked `user-invocable: false` in its front matter, the metadata block at the top of its `SKILL.md`. The same block lists six trigger phrases, a mix of plain-language terms and SDK identifiers:

```yaml
user-invocable: false
triggers:
  - "contact center ios"
  - "zcc ios"
  - "zoomccinterface ios"
  - "handleRejoinVideoOpenURL"
  - "zoomccservicedelegate"
  - "scheduled callback ios"
```